**Q: I'm new to all this, and my staff keep asking what the rules are for using AI at work. Is there anything from Anthropic's Claude Academy that touches on that for a small company?**

Yes. The Claude Academy course AI Fluency for Small Businesses includes guidance on AI use policies, which is the topic your staff are asking about. That guidance sits alongside the course's other material, the 4D Framework and its loops and their application to research, business data and everyday workflows. AI use policies are also among the subjects that the course's final quiz revisits. That quiz has 7 questions and requires 80% or higher to pass.